**Q: My understanding is that the Claude Code Migration Kit begins with a feasibility check that can actually tell you not to migrate. Is that right?**

Yes. You open Claude Code in the target repo and paste `prompts/00-feasibility.md` with its placeholders filled. The result is a read-only report containing the case for leaving the current language, three committed calls, a sketch of the kit's six steps for your repo, and a verdict. The three calls are whether the migration is structure-preserving or a redesign, what verification costs, and whether your tests survive.

"Don't migrate" is a valid outcome, and nothing else in the kit matters until the report says go. After a go, you work prompts `01`–`06` in order, one gate at a time.